An electronics repair shop's intake app sends Claude a wide photo of each circuit board and asks for the part numbers printed on the chips. The large chips come back right, but the small markings near the edge are often misread. The developer has been cutting photos into pieces by hand before uploading them.

A better fit on Claude Platform is to give Claude a crop tool, or an agent skill, so that it can "zoom" in on the regions of the image that matter. Anthropic's testing found consistent uplift on image evaluations when Claude could do this. The technique adds to the improved vision of Claude Opus 4.5 and Claude Opus 4.6. To build it, start from Anthropic's crop tool recipe in the cookbook: https://platform.claude.com/cookbook/multimodal-crop-tool.